# Design note: how Claude Code strips parent-supplied `sandbox.credentials`

An application that launches Claude Code can pass it parent settings when managed settings contain `parentSettingsBehavior: "merge"`. Among those settings may be `sandbox.credentials` entries. Claude Code does not forward them as written. It reduces them to a stripped form, with a separate rule for each kind of entry.

| Parent-supplied entry | What Claude Code forwards |
| :- | :- |
| `deny` entry | Its `path` or `name` and the mode, nothing more |
| File entry with `mode: mask` | A sentinel-only, whole-file mask with an empty `injectHosts` list |
| `envVars` entry with `mode: mask` | Nothing |
| `sigv4` block | Only `deny` values |
| `awsPairs` pair | Never a form that can re-sign |

Several consequences follow from the table.

Because a masked file entry arrives with no `injectHosts` values, the proxy does not substitute the real value for it on any platform. The entry also loses every structured-masking field, which prevents an extract pattern from the parent from displacing a stricter mask that a different settings source applies to that path.

For environment variables, dropping masked entries leaves `deny` as the single restriction a parent can express through `envVars`.

The `sigv4` rule goes further than filtering. If the parent defines the block at all, the three request forms `streaming`, `presigned`, and `sigv4a` are each pinned to `deny`.

An `awsPairs` pair that names one of the conventional AWS variables is swapped for an inert entry. That entry keeps the automatic pairing of `AWS_ACCESS_KEY_ID`, `AWS_SECRET_ACCESS_KEY`, and `AWS_SESSION_TOKEN` suppressed.